**Review comments on a draft rollout plan for staff-side EFS**

A company that serves Claude to its own customers drafted a plan to bring its employees' usage under Enterprise Frontier Safeguards (EFS), which is in beta on Claude Platform. Staff usage lives in the *internal organization*, which is separate from the organization that carries customer traffic. The draft read:

1. Create the internal organization in the Verification Portal.
2. Set up EFS in a new workspace there.
3. Tell the analysts to start sending requests.

*Comment on step 1.* The plan should warn that the link between the two organizations is permanent, whether the internal organization is created or an existing one is linked. If the portal says it copies zero data retention (ZDR) to the new organization, add a wait until Legacy ZDR is on there. Setting up EFS before that point stops the copy.

*Comment between steps 2 and 3.* Nothing in the draft confirms that the setup worked. Add a verification step: once EFS is set up in the internal organization, run the "Check your setup" procedure from the EFS setup guide.

*Comment on step 3.* An internal organization created in the portal can't send requests until it has credits or a contract of its own, so the plan needs to arrange one of those first.

*General comment.* The draft gives the admin nowhere to turn when something goes wrong. Name the EFS troubleshooting guide for platforms as the reference. It is written for companies that serve Claude to customers, and it covers refused changes, missing controls, and error codes.